A freelance grant writer, Amadou, does three kinds of work with Claude: tidying emails, drafting proposal sections, and occasionally picking apart a funder's long scoring logic. He treats them all the same and suspects he is overspending on some and shortchanging others.

Effort levels in the Claude app, which set how much thinking goes into a response, let him match the setting to the job. Low and Medium work well for routine tasks like the emails and stretch his usage further. High offers the best overall balance of quality and speed, which suits the proposal drafts. Max is the most thorough option, best for tasks requiring the deepest possible reasoning and most thorough analysis, such as the scoring logic. On a model that has effort levels, he clicks the model name next to the send button, clicks "Effort" and picks one.